`MCP_INSPECTOR_SECRET_KEY` places the key that encrypts MCP Inspector v2's secrets file in the Inspector's environment. There the same user or root can read it through `/proc/<pid>/environ`, and for a container `docker inspect` or `docker exec` reveals it. The key is also readable wherever it was stored for launching, such as a shell profile, an `.env` file or a Compose file. `MCP_INSPECTOR_SECRET_KEY_FILE` narrows exposure to whoever can read the key file, a group that still includes the Inspector's own user.